A purchase of $3 in Claude API credits is too small, since the minimum that Anthropic sets for buying credits is $5 USD. Once a developer has settled on an amount of $5 or more, the next step is to open the Claude Console and go to `platform.claude.com/spending/billing`. That address leads to the Billing page, where credits are bought.